**Q: After updating Claude Code on my Mac, computer use refuses more clicks than before, and one app seems to be look-but-don't-touch. Did I break something?**

Probably not, since that matches a deliberate change. Claude Code 2.1.336 updated computer use on macOS to newer safety rules. Under those rules more clicks are refused, and some apps are view only.

You may notice a separate change from the same version if you use auto mode: Claude Code 2.1.336 changed auto mode to review more Bash and PowerShell commands. The computer use update is specific to macOS, while the auto mode change concerns those two kinds of shell command.